**I was looking at the Fragua Data Spain plugin for Claude and assumed it's nothing more than a data connection, with no skills bundled in. Have I got that right?**

Not quite. The Fragua Data Spain plugin, which brings Spanish real estate insights from Fragua by Atlas Real Estate Analytics to Claude, has three components. One is a connector named Fragua Data Spain, which connects to apiv2.atlas-reanalytics.com. The other two are skills. The first, fragua-data-spain-governance, guides Spanish real-estate analyses that use Fragua Data Spain. The second, get-started, covers how to ask Fragua Data Spain for Spanish real estate market data, listings and demographics. So the data connection is there, and two skills come with it.